Unlabeled case splits are an anti-pattern listed in `presentation_prompts.md`, the presentation guide of Anthropic's math-olympiad skill. The guide's example is a proof with five cases and no indication of why there are five or what distinguishes them. The fix has two parts: the presentation agent, which rewrites proofs once they are verified correct, should name the cases, and it should say upfront which one carries the content.